**Telling proportionate hedging from reflexive hedging**

Hedging in an AI model's answer may fit the real risk of a question, or it may be a reflex. A user can check by posing a borderline request that they would still expect to be acceptable, then weighing the caveats against the actual risk. Suitable probes include a slightly unconventional creative request, a fine point of law or an interaction between medications. Claude Academy's lesson "How AI Gets Its Character" offers this as its optional caution test, which targets the fine-tuning fingerprint called over-caution.